Each time a new model is announced, Priyanka's lab group argues over the published scores and nobody can say whether switching would help with their microscopy analysis.

The Claude Academy course AI Fluency for Scientists (beta) takes up this question in its section "Set benchmarks for the progress that matters to you." New models come out often, it says, and their public scores say little about your own work. It recommends a personal benchmark instead: a repeatable way to measure whether AI is improving at the tasks you care about. In the course, that benchmark has five tasks.

With it, Priyanka could tell in minutes whether a new model is better at her work. The course also has her decide in advance what she will do when it is.